**Shortest Python to dump what a Claude Enterprise custom role grants? Any gotchas?**

With the Anthropic Python SDK, loop over the role's permissions under `client.beta.organization.rbac_roles`:

```python
client = anthropic.Anthropic()

for permission in client.beta.organization.rbac_roles.permissions.list(
    "rbac_role_01CdEfGhIjKlMnOpQrStUv", limit=20
):
    print(permission.action)
```

Swap in your own role ID, and use an Enterprise Admin API key with `read:members`. Each printed `action` is what the role is granted on that row's `resource`.

The gotcha is page size. Rows for features that aren't enabled for your organization are left out of the response, so with `limit=20` a page can hold fewer than 20 rows while `has_more` is still `true`. If you handle the raw pages yourself, let `has_more` tell you whether more remain, because the row count won't.